**Unified Claude and where a member's tasks run**

Unified Claude, one of the products included in the unified HIPAA configuration on Claude Enterprise plans, changes where a member's tasks run. After it is on for a member, tasks they start in a conversation run in the cloud. Local work doesn't necessarily end, though. If Cowork is also on for that member, two kinds of task can still run on their computer: a new scheduled task, and a new task in an existing local project.